**I've logged tokens per task for a sample of my Claude agent's runs, all without a budget. Should my first `task_budget` be the average?**

Start at the 99th percentile (p99) of your measured per-task token spend, not the average. A task budget, in beta on the Claude Messages API, is the advisory token allowance that Claude paces against across an agentic loop. A budget that is clearly too small for a task can lead supported models such as Claude Opus 5.6 to scope the work down or stop early.

Put the p99 figure in `task_budget.total` inside `output_config`, provided it meets the 20,000-token minimum. Check how Claude's behavior changes with the budget in place, and then adjust it up or down.